Porting a structured outputs request from one Claude SDK language to another changes the type names but leaves the schema's position alone. Structured outputs hold Claude's reply to a JSON schema, and a plain schema always belongs in the output config's format. A team rewriting a TypeScript service in Go would replace the `jsonSchemaOutputFormat()` result in `output_config.format` with an `anthropic.JSONOutputFormatParam` placed inside `anthropic.OutputConfigParam`. For a rewrite in Java or C#, the matching pair is `OutputConfig` as the outer type and `JsonOutputFormat` as the inner one.

```java
OutputConfig outputConfig = OutputConfig.builder()
    .format(JsonOutputFormat.builder().schema(schema).build())
    .build();
```